**Q: How do I see when somebody sends Cowork a request, and will I get the actual words they typed?**

Look for the `user_prompt` event, which Cowork exports through OpenTelemetry each time a user submits a prompt. Monitoring is available on Team and Enterprise plans. On top of the standard attributes such as `session.id`, the event has four more: `event.timestamp` (an ISO 8601 timestamp), `event.sequence` (a counter for ordering events with the same timestamp), `prompt_length` (the prompt's length) and `prompt` (the prompt content). The typed text isn't guaranteed to be there. Its inclusion depends on your content capture settings, which control what content events carry in addition to metadata.